**Harassment, whistleblower, or legal: a restricted topic in smart reports**

"Harassment, whistleblower, or legal" names a restricted topic category in Claude smart reports, the team usage analysis feature on Claude Enterprise plans. It includes harassment or discrimination complaints, whistleblower reports, and privileged legal content about the workplace. Custom questions in a report can't target this material. If Claude identifies a session as involving it, the session is used only for aggregate analysis and the report shows no session summary. Both guardrails are always on.